Jonas works at an agency and handles messaging for several clients, each in a separate space. His recurring fear is changing the wrong client's campaign by mistake, and he wants to know what would stop Claude from doing the same.

The listing for the Customer.io connector for Claude describes safeguards for this. Before any write or delete, Claude names the account and workspace it will change and waits for the user's yes. The server adds its own check: it refuses a call whose names don't match. Writes can also be previewed first with a dry run. In practice, Jonas can ask for a dry run of a campaign edit, read the account and workspace names that Claude states, and say yes only when they belong to the client he intends.